To get a data report inside a Slack thread, a user can mention a bot with a CSV, and the report arrives in-thread; replying afterward continues the same Claude Managed Agents session. Behind the bot is the analyst agent built in `data_analyst_agent.ipynb`. The Claude Managed Agents cookbook that puts this Slack wrapper around the analyst is `slack_data_bot.ipynb`.